**`use anthropic::types::messages::...` for Message Batches code**

`anthropic::types::messages` provides `StopReason`, and its `batches` submodule provides the batch types used with Claude's Message Batches API in the Anthropic Rust SDK. A program that builds, polls and reads batches can import them this way:

```rust
use anthropic::types::messages::StopReason;
use anthropic::types::messages::batches::{
    BatchCreateRequest, BatchCreateRequestParams, MessageBatchProcessingStatus, MessageBatchResult,
};
```

The two `BatchCreate` types build requests, `MessageBatchProcessingStatus` drives the polling check, and `MessageBatchResult` together with `StopReason` is matched when reading results.